Even a single reply to a Claude Managed Agents session goes out as a list. A TypeScript client with just one custom tool result or one tool confirmation still puts it in an array, makes that array the `events` property of an object, and passes the object after the session ID. The method with this two-argument shape is `client.beta.sessions.events.send`, in the SDK's beta namespace:

```typescript
await client.beta.sessions.events.send(
  session.id,
  {
    events: [
      {
        type: "user.custom_tool_result",
        custom_tool_use_id: "sevt_abc123",
        content: [{ type: "text", text: "All 42 tests passed." }],
      },
    ],
  },
);
```